A publishing company already runs a service that turns cluttered web pages into clean text, and editors paste its output into Claude by hand. The platform engineer wants Claude to use the service whenever it reads a page.

Claude Desktop on 3P supports this through the `replacesBuiltinTools` object on a remote entry in `managedMcpServers`, the list of administrator-managed MCP servers. It makes Claude's web fetch get every page through a tool of that server, here one named `read_page`:

```json
"replacesBuiltinTools": { "WebFetch": "read_page" }
```

The object belongs on one server only; setting it on more turns web fetch off. The server also decides what it reaches, since `allowedEgressHosts` and the sandbox do not limit it. The engineer should list `WebFetch` in `disabledBuiltinTools` as well, for older versions, for Claude Code outside the app and for groups without this server.